**Delete Plugin (Claude API)**

Delete Plugin permanently removes a Plugin together with every version it holds. The effect is exactly the same as an administrator deleting the Plugin in claude.ai. It works on Plugins that belong to the organization and on Plugins that belong to a member, even a member who has since left. Anthropic's documentation warns against deleting a Plugin only because your pipeline did not create it: a member or an administrator might have added it in claude.ai.

```
DELETE /v1/organizations/plugins/{plugin_id}
```